Logging every event from a Claude Managed Agents session, including each thread's own stream, still leaves one artifact uncaptured. A team that archives a run over several hundred documents will hold phase names, thread inputs and timings, yet nowhere in that log is the plan the agent authored to coordinate the run. That plan is the dynamic workflow, part of the beta multiagent feature set (header `managed-agents-2026-04-01`), and the API exposes it through neither streams nor endpoints. Only the agent that wrote it can reproduce it on request.